Claude can take on writing, design and reporting work for a marketing team, and what it can do depends on what the team gives it. Supplied with the company's brand guidelines and approved wording, Claude can draft copy and lay out designs in that brand. Once channel tools such as HubSpot are connected, it can also build the readout of a launch's results. Typical outputs are launch graphics, a campaign brief and a results deck, each made to the brand guidelines.